**Telling whether an Artifact version ZIP is complete**

Two checks show that a ZIP archive of an Artifact version was cut short: it won't open, or its index is missing from the single top-level folder. That folder is named for the Artifact and version and also contains `files/`, where the included files sit. The second check works because the Claude Compliance API writes the index after everything else when serving `GET /v1/compliance/apps/code/artifacts/{artifact_id}/versions/{version_id}` with `multi_file_format=zip`. The index file to look for is `files.json`.